**Q: Can I skip the agent step in Claude Managed Agents and just open a session with a model name and system prompt? I only want a quick test.**

No. A Managed Agents session needs an agent that already exists, so always start with `client.beta.agents.create()`. The `model`, `system` and `tools` settings are set on the agent object, and the session then refers to that agent. In the Anthropic Python SDK:

```python
agent = client.beta.agents.create(
    name="Code Reviewer",
    model="claude-opus-5-6",
    system="You are a senior code reviewer.",
    tools=[
        {
            "type": "agent_toolset_20260401",
            "default_config": {"permission_policy": {"type": "auto"}},
            "configs": [
                {"name": "web_fetch", "enabled": False},
                {"name": "web_search", "enabled": False},
            ],
        },
    ],
)

session = client.beta.sessions.create(
    agent=agent.id,
    environment_id=environment.id,
    async_tools={"type": "enabled"},
)
```

Here `environment` is the result of an earlier `client.beta.environments.create` call.